**The `... [N characters truncated] ...` marker**

`... [N characters truncated] ...` is the marker Claude Code places in a long `error` string sent to a `PostToolUseFailure` hook, the hook that runs when an executing tool fails. The truncation happens in the middle of the string, around the marker. Claude Code can also insert lines of its own into the same string, such as `Command timed out after 2m 0s`.